**Does typing `think harder` in Claude Code actually unlock more reasoning?**

It isn't a keyword. With current Claude models in Claude Code, `think hard`, `think harder` and `be thorough` are ordinary prompt text. They nudge Claude within whatever effort setting it already has, and they don't raise that setting. When you want more reasoning, the effort setting is the control to change.

`ultrathink` is the one that still works. Including it in a prompt asks for deeper reasoning on that single turn, and it leaves your effort setting untouched.